**`POST /v1/deployments/{deployment_id}/archive`**

This route of the Claude API archives one deployment in the Claude Managed Agents beta. A deployment is a configured instance of an agent. The route has a single path parameter, `deployment_id`, a string that holds the unique identifier of the deployment to archive. For a deployment whose ID is `depl_011CZkZcDH3vPqd7xnEfwTai`, the request line is:

```
POST /v1/deployments/depl_011CZkZcDH3vPqd7xnEfwTai/archive
```